Capital letters trip up a bakery franchise's cost dashboard twice. Filtering for `downtown` misses the usage labeled `Downtown`, and a lookup of `store` in grouped rows finds nothing even though the request worked.

Project tag keys and values follow different case rules in the Usage and Cost Analytics API (beta, header `analytics-usage-cost-2026-08-24`). In a request, keys aren't case-sensitive and values are. If the key is stored as `Store`, both of these filters match the value `Downtown`:

```
tags[claude_project][store][]=Downtown
tags[claude_project][STORE][]=Downtown
```

Sending `downtown` as the value doesn't match it. Rows show the key as it's stored, whatever spelling the request used, so the dashboard code has to read `Store`. Filter keys and values are part of the URL and can appear in request logs.